# Troubleshooting: unexpected results in `dontAsk` mode

These entries cover headless agents built with the Claude Agent SDK (Python or TypeScript) that run in the `dontAsk` permission mode. The mode exists to give a hard deny to each call that would otherwise prompt.

**My `canUseTool` callback isn't called for denied tools.** This is the intended behavior. `canUseTool` is the function your application supplies for calls that still need approval, and in `dontAsk` Claude Code denies such calls without consulting it. A mod you installed can still approve some of those calls.

**Claude read files although I approved nothing.** Calls that need no approval in `default` mode keep running, and file reads inside your working directories are among them. Most calls matching an allow rule run too, as do most calls that a `PreToolUse` hook approves.

**My `PreToolUse` hook returned `allow`, but the call wasn't approved.** A hook's `allow` doesn't approve three kinds of call: a recognized critical-path removal such as `rm -rf ~`, a read from a network path by a file-reading tool, and a call to an `always_ask` tool. The check that recognizes critical-path removals can miss some commands, so don't assume that it catches every dangerous deletion.

**I switched from `dontAsk` to `plan` and calls are denied instead of reaching my callback.** In `plan` mode Claude explores the codebase and produces a plan, and a number of calls normally reach `canUseTool`. In sessions whose behavior changes on February 16, 2027, entering plan mode from `dontAsk` means that Claude Code can deny calls that would otherwise have reached your callback.